brevo-account-audit is a skill included in Brevo Skills – Automations.app, a plugin in the Claude marketplace. It audits two things, Brevo settings and aggregate reports. The listing gives the audit's aim as prioritizing fixes in five areas: consent, sender authentication, campaigns, automation and transactional email.